**From a Zoom Windows task to its example**

A developer who wants a virtual camera, microphone or share on the Zoom Meeting SDK for Windows can read Send Raw Data, while screen share capture is shown in Share Raw Data Capture. YUV420 video and recording vs streaming are in Raw Video Capture, MP4 recording with its permission flow is in Local Recording, and SDK-rendered video containers are in Custom UI Video Rendering. JWT authentication is in Authentication Pattern. Breakout Rooms, Chat (rich formatting) and Captions & Transcription (live transcription and closed captions) complete the set. All are working-code examples of the zoom-meeting-sdk-windows skill in Anthropic's knowledge-work-plugins repository.